# Reference: `waypoints/decision.json`

The Decision & Notification subskill of the Prior Authorization Review Skill (a Claude Code skill in Anthropic's anthropics/healthcare repository) writes its final decision record to `waypoints/decision.json`. The skill's template, with placeholder values, is:

```
{
  "request_id": "...",
  "decision_date": "ISO datetime",

  "decision": {
    "outcome": "APPROVED/DENIED/PENDING",
    "auth_number": "PA-YYYYMMDD-XXXXX" or null,
    "valid_from": "YYYY-MM-DD" or null,
    "valid_through": "YYYY-MM-DD" or null,
    "limitations": [...] or null,
    "override_applied": true/false
  },

  "rationale": {
    "summary": "...",
    "supporting_facts": ["...", "..."],
    "policy_basis": "..."
  },

  "audit": {
    "reviewed_by": "AI-Assisted Review",
    "review_date": "...",
    "turnaround_hours": float,
    "confidence": "HIGH/MEDIUM/LOW",
    "auto_approved": true/false
  },

  "notification": {
    "letter_file": "outputs/notification_letter.txt",
    "sent_date": "..."
  }
}
```

**Top level.** Two plain fields, `request_id` and `decision_date`, sit beside four objects.

**`decision`.** This object states the outcome and whether an override was applied. The authorization number uses the format PA-YYYYMMDD-XXXXX. The number, both validity dates and the limitations list may each be null.

**`rationale`.** A summary, a list of supporting facts and the policy basis explain the decision.

**`audit`.** The reviewer field reads "AI-Assisted Review". Turnaround is stored in hours as a float, confidence takes one of the levels HIGH, MEDIUM or LOW, and `auto_approved` is true or false. The review date is kept in `review_date`.

**`notification`.** The letter's path and its sent date are recorded here.

The record is one of two files that the subskill produces. The other is the provider letter, saved as `outputs/notification_letter.txt` or `.pdf`. After both are written, the closing summary lists them along with three review metrics: turnaround time, review type and confidence level. The user is then offered three choices: view the decision letter, start a new prior authorization review, or exit.